**Decision guide: which kind of request does the Claude Tag task need?**

Claude Tag is Claude working in workspace channels, where people address it as `@Claude`. Most delegated tasks suit a standard request with a goal, inputs, a check and priorities, but three kinds of work call for an adjustment.

| Kind of work | What to put in the request |
|---|---|
| Big and complex, needs planning | Ask Claude to propose an outline of its plan, so that both sides align on an approach before it starts. |
| Exploratory or ambiguous | Say that it is exploratory, give the question and why it matters, and leave room for Claude to propose a few directions before deciding how to execute. |
| Proactive or scheduled | Tell Claude what it owns and where the human decides. |

For the proactive case, one method is a north star. A person posts one ambitious, measurable goal in a channel that Claude reads and pins it there. Claude in that channel can then propose work toward the goal on its own.

Two questions apply to every row. The first is where the work should happen. Whoever picks the task considers who can see it in the channel, and sensitive work goes to a private channel. The task itself is best framed as an outcome to reach and not as a sequence of instructions to follow.

The second question is what Claude should favor. A request can name the audience, the level of polish, things to avoid, and the decisions that must come back to the requester. These statements matter when Claude meets a choice that nobody anticipated, because they guide its judgment at that point.